**What's the testdino-sessions skill actually for? I saw it in the TestDino plugin and couldn't tell from the name.**

The testdino-sessions skill handles exploratory testing sessions in TestDino. It belongs to the TestDino plugin in the anthropics/claude-plugins-community GitHub repository, and it applies when a user wants to browse, inspect, create or update those sessions. It covers four tools: `list_sessions` for finding sessions, `get_session` for viewing one session in detail, `create_session` for making a new one, and `update_session` for changing an existing one. The plugin connects AI coding agents to test data through the TestDino MCP server, so a plain-language request such as listing the exploratory sessions in a project falls within this skill.